Afraid of applying a change twice, a developer at a veterinary supply wholesaler made her script stop at the first server error while labeling Claude projects by product category. It also pauses a fixed five seconds after any `429`, a number she guessed.

The Admin API for project tags (beta, header `ce-project-tags-2026-10-09`) has a clear retry rule for each status:

- After a `429` error, read the `retry-after` header, wait that number of seconds, and send the request again.
- After a `503` error, send the request again.

Her worry concerns the second case. When a `POST` request returns `503`, the change might already be in place, so the error doesn't prove that nothing happened. Repeating the request leaves the same result, which makes resending safe. She can replace the hard stop with a retry and replace the guessed pause with the value of `retry-after`.